**Confirming a successful link without counting on Anthropic's email**

After **Link and authorize**, the browser returns to the app with no confirmation screen, and an email may not follow. Anthropic stays silent when the back end skips the code exchange, and also when an already linked customer approves once more. Only an exchange that follows approval of a new link produces the message, whose delivery isn't guaranteed. Apps using the Linked billing beta on Claude Platform should therefore not depend on this linking email to inform customers.